`prefix_mismatch_behavior`, set under `thinking.block_binding`, works one Claude Messages API request at a time. It accepts `"error"` or `"drop_block"`. Giving it an explicit value together with the beta header `thinking-binding-controls-2026-08-01` turns on enforcement of the preserved-thinking check for that request and adds the report to the response. The check verifies that each replayed `thinking` block matches the conversation that produced it. After an edit to earlier turns, `"error"` fails the request, while `"drop_block"` loses the reasoning that follows the edit point.